The logging code for a supply-chain risk agent reads `cleared_tool_uses` from every trimming record the Claude API returns. It worked until the team also began dropping old reasoning, and now some records lack that field.

The two context editing strategies (beta header `context-management-2025-06-27`) report different statistics in the response's `context_management.applied_edits` array. An entry for thinking block clearing carries `type`, `cleared_thinking_turns` and `cleared_input_tokens`. An entry for tool result clearing carries `type`, `cleared_tool_uses` and `cleared_input_tokens`:

```json
"applied_edits": [
  {
    "type": "clear_thinking_20251015",
    "cleared_thinking_turns": 3,
    "cleared_input_tokens": 15000
  },
  {
    "type": "clear_tool_uses_20250919",
    "cleared_tool_uses": 8,
    "cleared_input_tokens": 50000
  }
]
```

The logger should check `type` first and read the matching count. Both kinds of entry include `cleared_input_tokens`, so that field can be read from either one.